When a Claude agent takes too long or spends too much per task, one remedy is to make it aware of the clock. Say that time matters, using either the system prompt or the opening `user` message, and also include how much time has passed in each request that you send through the Claude API. This is known as showing the model elapsed time. It trades some score for speed and savings, which is why a check against your own tasks comes first.